**Q: I assumed connectors and groups were taught together in Claude Academy's Claude Enterprise deployment course, but I can't find them side by side. Am I wrong?**

They are in separate parts of "Deploying Claude Enterprise with confidence". The lesson "Your groups" belongs to Structure & Identity, where it follows "One organization or many". The lesson "Connectors" belongs to the next part, Access, where it follows "Surfaces each group gets". Each of these two parts has two lessons, so the sequence across them is "One organization or many", "Your groups", "Surfaces each group gets" and then "Connectors". Groups do appear in an Access lesson title, which may be what you remembered.